**Q: Should the effort system message go before or after the user message I want it to affect?**

Either can work, because the position of the message decides the starting turn. In Claude's per-message effort beta, where an empty `system` message carries a new level in `output_config.effort`, there are two cases:

* If the message comes directly after a `user` turn with new input, Claude's reply to that same turn runs at the new level.
* In any other position, such as after an `assistant` turn, the level waits for the next `user` turn with new input.

So placing it between an assistant reply and your new user message affects that new message, and so does placing it right after the new user message. A turn with only `tool_result` blocks is not new input.